A deployment script for a subtitle-polishing tool exports `CLOUD_ML_REGION` and `ANTHROPIC_VERTEX_PROJECT_ID`. The Java team is now moving from Claude Models on Google Cloud (Google managed) to the Anthropic-managed offering, and assumed that the same two exports would carry over.

In the Anthropic Java SDK, each Google Cloud backend reads its own variables when created with `fromEnv()`:

- `VertexBackend.fromEnv()`, for the Google-managed offering, reads `CLOUD_ML_REGION` and `ANTHROPIC_VERTEX_PROJECT_ID`.
- `GoogleCloudBackend.fromEnv()`, for the Anthropic-managed offering and in beta, reads `ANTHROPIC_GOOGLE_CLOUD_WORKSPACE_ID` and `ANTHROPIC_GOOGLE_CLOUD_PROJECT`.

The script therefore needs the second pair. Both `fromEnv()` methods use Google's Application Default Credentials, and both classes also offer `builder()` as the other way to create them.

```java
AnthropicClient client = AnthropicOkHttpClient.builder()
    .backend(GoogleCloudBackend.fromEnv())
    .build();
```